A percentage with n/N beside it, a mean±sd figure, and a float score carrying a per-rep `explanation` are the three forms a criterion can take in a hillclimb eval report. The first comes from declaring the metric `"binary"`, the second from `"float"`, and the third from `"judge"`. All three values go in the same place, the `kind` field of a `Metric` object in the hillclimb/v2 `state.json`:

```json
[
  { "id": "passed", "kind": "binary" },
  { "id": "overlap", "kind": "float" },
  { "id": "clarity", "kind": "judge" }
]
```